**Q: Which endings of a streamed Claude turn should make my Python tool loop throw instead of quietly carrying on?**

Raise on `schema_enforcement_failed`, which means the output never matched the schema. Then, once pauses, normal exits and truncation are handled, raise on any remaining `stop_reason` other than `tool_use` when tool blocks are present:

```python
# pause_turn is handled above
if response.stop_reason == "schema_enforcement_failed":
    raise RuntimeError("output never matched the schema")

tool_uses = [b for b in response.content if b.type == "tool_use"]
if response.stop_reason in ("end_turn", "refusal") or not tool_uses:
    break
if response.stop_reason == "max_tokens":
    raise RuntimeError("tool input truncated; retry with a higher max_tokens")
if response.stop_reason != "tool_use":
    raise RuntimeError(f"stopped early: {response.stop_reason}")
```

`response` is the message from `stream.get_final_message()` on the Claude API. The last branch catches stop reasons that you did not list, so tools execute only after a turn that ended with `tool_use`.